# Reviewer's guide: spotting and grading deck problems

This guide follows the `ib-check-deck` skill in the Pitch Agent plugin of Anthropic's `anthropics/financial-services` repository, which has Claude review investment banking (IB) presentations.

**If the item is a figure,** Claude confirms, in addition to whatever the skill's extraction script flags, that totals sum, percentages add up and growth rates agree with their endpoints. It also checks that the deck sticks to one of $M or $MM, and that fiscal year (FY), last twelve months (LTM) and quarterly periods are aligned and labeled explicitly.

**If the item is wording,** the standard is the IB register, the tone expected of banking decks. Casual phrases like "pretty good" and "a lot of" break it, as do contractions, exclamation points, vague quantifiers with no numbers, and different terms for one concept. The file `references/ib-terminology.md` holds replacement patterns.

**If the item is visual,** each slide is inspected for charts without source citations, absent axis labels, inconsistent typography, drifting number formats (1,000 in one place, 1K in another), drifting date formats, and gaps in footnotes or disclaimers.

**Assigning a severity**

| Severity | Covers | Consequence |
|---|---|---|
| Critical | Number mismatches, factual errors, data contradicting narrative | Blocks client delivery |
| Important | Language, missing sources, terminology drift | Should fix |
| Minor | Font sizes, spacing, date formats | Polish |

**Ordering the report.** The structure comes from `references/report-format.md`, and critical findings go first. When none exist, the report states that explicitly, since a statement such as "no number inconsistencies found" is itself a finding.